**Q: My understanding is that most people at Sanofi use Claude every day, through an in-house app. Have I got that right?**

Yes, by Sanofi's own account. The company says that Claude is used on a daily basis by the majority of its employees, whom it calls Sanofians, within its internal Concierge app. Sanofi describes Claude, paired with internal knowledge libraries, as having become integral to its AI-driven transformation. On results, it reports "significant efficiency gains across the value-chain" that come from optimizing its processes, and it says the enterprise-wide deployment has enhanced how its teams work. These are Sanofi's claims, quoted on Anthropic's Claude for Life Science Teams page.